**Q: Which OTel attribute has the Managed Agents session ID? My `anthropic.sessions.list` spans don't seem to have one.**

Look for `anthropic.session.id`. It's a string attribute on the OpenTelemetry spans of a Claude Managed Agents session, and its value is the session ID.

The gap on `anthropic.sessions.list` is expected. The attribute is absent on spans for methods that don't act on one session, and listing sessions is such a method, so there is no single ID to record. Write your queries and dashboards so that they tolerate a missing `anthropic.session.id` on those spans, and use the attribute on the spans that do have it to group a session's work together.